`response_inclusion` accepts `"excluded"` on the Claude API web search tool, version `web_search_20260318` or later, and defaults to `"full"`. With `"excluded"`, the response omits each nested `server_tool_use` block and its result block when a completed code execution call in the same response consumed that result. Two cases are always returned in full so that they can be sent back in the next request: results of direct calls, and results from code execution calls that paused before completing.

```json
{
  "tools": [
    {
      "type": "web_search_20260318",
      "name": "web_search",
      "response_inclusion": "excluded"
    }
  ]
}
```